**Keeping MCP discovery-cache entries on an unreliable network in Claude Code**

On a connection that drops now and then, a single failed refresh can cost Claude Code an MCP (Model Context Protocol) discovery-cache entry. Claude Code refreshes an entry in the background when, at startup, its age exceeds `MCP_DISCOVERY_CACHE_TTL_S`. After too many consecutive failures, the entry is discarded and the server gets connected at the next start. The number of failures is controlled by `MCP_DISCOVERY_CACHE_STRIKES`, which defaults to 1; raising it lets the entry survive one bad refresh. It needs v2.1.238 or later.